Web search on the Anthropic API launched on May 7, 2025 with support for three models: Claude 3.7 Sonnet, the upgraded Claude 3.5 Sonnet, and Claude 3.5 Haiku. Its launch price had two parts. Searches were billed at $10 per 1,000, and standard token costs applied on top of that. Developers got started by enabling the web search tool in their API requests.